**"Revoke the old CA" as the closing step for a supplied server certificate**

"Revoke the old CA" ends the procedure for replacing the certificate authority (CA) behind a server certificate you supplied to a Claude Enterprise MCP tunnel. You ask an Owner (Owner or Primary Owner) to revoke, under **Certificates** on the tunnel's page, the CA whose fingerprint matches the old one you recorded. Make the request only after the tool-call test passes, since installs still using a revoked CA fail immediately. If the old CA was already revoked, skip this step.